Matching spend to a person in a Claude Enterprise cost report takes an identifier, a contact address and an amount. Rows from the Usage and Cost Analytics API grouped by actor supply these as `group.actor.user_id`, `group.actor.email_address` and `cost.amount`, the last measured in minor units of the currency named in `cost.currency`. With the Python SDK, confirm that the actor exists and has type `user_actor` first:

```python
client = anthropic.Anthropic()

for cost_row in client.beta.organization.analytics.cost.list(
    starting_at="2026-06-01T00:00:00Z",
    actor_types=["user_actor"],
    group_by=["actor"],
    limit=1000,
):
    actor = cost_row.group.actor
    if actor is not None and actor.type == "user_actor":
        print(actor.user_id, actor.email_address, cost_row.cost.amount)
```